Two API keys have to be set as environment variables before the classification prompts in Anthropic's claude-cookbooks repository can be evaluated with Promptfoo:

```
export ANTHROPIC_API_KEY=YOUR_API_KEY
export VOYAGE_API_KEY=YOUR_API_KEY
```

`YOUR_API_KEY` is a placeholder for the actual key in each line. With both variables defined and the terminal in the `./evaluation` directory, the evaluation starts with this Promptfoo command:

```
npx promptfoo@latest eval
```